Cleanup day has arrived at an animation studio. The "pipeline version" label is no longer used and has been archived in claude.ai, as has one finished film title under the "film" label. A tools developer must decide what the maintenance script may still attempt on Claude projects.

In the Claude Admin API (beta for project tags, header `ce-project-tags-2026-10-09`), "pipeline version" is a tag key and the film title is a value. For an archived tag key, removal still works: Update Project Tags (`POST /projects/{claude_project_id}/tags`) can take its value off a project. Giving a project a new value for that key isn't possible, and neither is adding values to the key's list.

The archived film title can't be set on a project that lacks it, though projects that have it keep it. The script can therefore strip "pipeline version" from projects, but it should not assign either retired item anywhere new.